**What do `organization_ids[]` and `group_by[]=organization_id` do, and can any analytics key use them?**

Only a parent organization's key can. These two parameters belong to parent-level reporting in the Usage and Cost Analytics API (beta), where both the usage and cost endpoints report across child organizations, meaning the organizations linked under a parent. You need a `read:analytics` key created at the parent organization level.

With neither parameter, each row sums usage or cost over the children. Adding `group_by[]=organization_id` gives every child organization rows of its own. `organization_ids[]` narrows the report to the children whose IDs you list. Check those IDs carefully, because one that isn't a child of the parent matches nothing.